For the user to receive a file from the SRE agent in Anthropic's "Ship Your First Managed Agent" workshop, the file must be placed under `/mnt/session/outputs/`; nothing outside that directory gets to the user. For this reason the postmortem has a set destination, `/mnt/session/outputs/postmortem.pdf`. The path and the rule behind it are both stated in the workshop's postmortem-report skill.